**Does a `pause_turn` end the run in the Go tool runner?**

*My plan was to catch it and restart things myself. Same worry about truncated tool calls.*

Neither case needs your code. The beta tool runner in Anthropic's Go SDK (`BetaToolRunner`) resumes a `pause_turn` by itself. That stop reason appears when a server-side tool hits its iteration limit and the request has to be re-sent to continue.

The second case is a tool call that `max_tokens` cut off before Claude finished writing it. The runner doesn't run that call. The re-sending work falls to you in a manual loop, where you compare `resp.StopReason` with `anthropic.StopReasonPauseTurn` and send the conversation again.